# Pre-mortem: what could go wrong after content scanning is switched on

An organization owner plans to enable content scanning, an organization setting in claude.ai for Claude Enterprise plugins. From then on, newly stored versions are scanned (claude.ai exempts some), and the Plugins API reports each outcome in `content_scan`. The team listed the failures it could foresee.

**The setting is not offered.** Organizations that use customer-managed encryption keys or zero data retention do not get scanning.

**Existing plugins vanish on day one.** A version that was never scanned, such as one stored before the switch, has `content_scan: null`. The scan does not withhold it, and it can still be made the served version, the one members receive. The same holds for `completed` with `pass` or `warn`. Members still need installation settings that make the plugin available.

**The nightly upload interrupts access.** This risk is real. An API upload does not wait for its scan, which runs in the background, and on an unpinned plugin it is normally served at once. Members then lose the plugin until the scan is `completed` with `pass` or `warn`. Pinning the plugin first holds members on the current version, at the cost of a pin that can never be undone.

**Someone expects a fallback.** None exists. While the served version is `processing`, `completed` with `fail` or `unknown`, or `errored` for a `reason` other than `scan_unavailable`, the plugin is withheld and no earlier version is served instead.

**The promotion script meets new errors.** A request to serve a version now returns `409 scan_pending` during `processing`. It returns `400 scan_failed` for `fail`, `unknown`, or an `errored` scan whose `reason` is not `scan_unavailable`.